How often may the cheap model phone the expensive one, and how long may the answer run? The founder of a furniture-assembly manual generator wants control over both before choosing an API, and he would like caching options too.

The feature is Claude Platform's beta advisor, where a lower-cost executor model asks a stronger advisor model for guidance mid-generation. The controls he wants exist on one API only. The Messages API advisor tool, type `advisor_20260301`, takes `max_uses`, `max_tokens` and caching options. It is added to the request's `tools` with the advisor model and needs the `advisor-tool-2026-03-01` beta header. Claude Managed Agents enables an advisor through `"advisor": {"type": "enabled", "model": ...}` in the agent's `multiagent` block, and that setting accepts no `max_uses`, no `max_tokens` and no `caching`. Since he needs those three, the manual generator belongs on the Messages API.